Home office, QBI (qualified business income) and depreciation deductions are not applied in the estimate, and state taxes are left out, while the deductible half of self-employment tax is counted. An owner or accountant finds these points as bullets, along with the bracket rate and the business structure that were assumed. They make up the eighth and last section, Assumptions, of the quarterly estimated tax summary from tax-season-organizer, a skill in Anthropic's Small Business plugin.